**Where Zoom users may be pointed instead of Scribe**

Someone who wants live meeting streams from Zoom may be directed to RTMS. A need for visible capture inside a meeting may lead to Meeting SDK Linux bots, and a need for Zoom-generated summaries and transcripts may lead to AI Companion or the REST APIs. These related products can draw users away from Scribe, the transcription service that Zoom places under `AI Services`. The Scribe skill of the partner-built Zoom plugin for Claude, in the anthropics/knowledge-work-plugins repository, lists these paths as product positioning drift.